A web developer named Ilse has been hired to build a custom shop front for a client who sells meal kits through Subbly. Shoppers need to pick a plan, choose a size, answer a short questionnaire and reach the cart from her own pages.

The Subbly Ecommerce Toolkit plugin in the Claude marketplace includes a component for this work, `subbly-cart-and-checkout`. According to its description, it helps write storefront code for the Subbly cart and checkout. That includes loading the hosted cart widget, a script named SubblyCart.js, and adding products, plans, variants, bundles and surveys to the cart with `useSubblyCart`. Ilse's plans, sizes and questionnaire correspond to the plans, variants and surveys on that list, so this is the component that fits her storefront code.